Marcus leads a help desk for a subscription software product. His team sorts incoming requests with keyword rules in a spreadsheet, pastes answers from help articles, and argues over which cases deserve a senior person's attention.

To explore an agent for that work, he should choose the `customer-support/` breakout in Anthropic's Agent SDK workshop, found under `02-breakouts` in the `anthropics/agent-sdk-workshop` repository. Breakouts are exercises where participants assemble an agent from pre-built tools and sub-agents and write its prompt. The `customer-support/` use case is ticket triage, responses grounded in a knowledge base (KB), and escalation judgment, which mirror the three things that Marcus's team does by hand. It is meant for people in support, CX or customer-facing products. He edits `config.py`, runs `./workshop breakout <name>`, and compares results against the mock data that the breakout supplies.